Chat, email and cloud storage are the three tools to connect first, each through MCP, for a team setting up search across its company's apps. A wiki, project management tool and CRM can follow later as the need arises. That staged approach is Anthropic's recommendation in the getting-started instructions of the README for its Enterprise Search plugin, which is published in the knowledge-work-plugins GitHub repository.